During code review at a board-game publisher, someone asks a side question about the rulebook generator: once Claude finishes a request that used the uploaded layout instructions and scripts, is that material kept or discarded?

The folder is an Agent Skill, a bundle of instructions, scripts and resources that Claude uses through the Messages API and the code execution tool. Agent Skills are not covered by Zero Data Retention (ZDR) arrangements. Skill definitions, such as the publisher's layout folder, and execution data from running a Skill are both retained according to Anthropic's standard data retention policy.

The answer for the reviewer is that the standard policy governs this part of the generator. That holds even for an organization that has a ZDR arrangement, since Skills are not eligible for it.